**Migration notes: moving code that ran without thinking to Claude Sonnet 5.6**

Suppose a Messages API application was written and tested with thinking off, so that Claude answered without reasoning first. Keeping that setting was legitimate: code built and tested with no thinking is one of the two cases that justify turning it off, until the code can be tested again. The other case is a short task that was measured at `low` effort and was still too slow.

That setting can't be carried over to Claude Sonnet 5.6. The model always thinks, and no `thinking.type` value switches its thinking off. The migration goes as follows.

1. **Remove the off value.** Delete the `"disabled"` or `"between_tools"` setting from the request, because code that turns off thinking fails on a model that always thinks.
2. **Begin at `low` effort.** This is the recommended starting point when moving to Claude Sonnet 5.6 from thinking off.
3. **Test again.** The earlier test results came from runs with no thinking.

Lower effort is also the preferred route to faster or cheaper responses in general, on models that could turn thinking off. It leaves Claude able to think when a rare hard request arrives.

If retesting has to wait, the application can stay on a model that supports turning off thinking:

- Opus: `claude-opus-5`, `claude-opus-4-8`, `claude-opus-4-7`, `claude-opus-4-6`, `claude-opus-4-5-20251101`
- Sonnet: `claude-sonnet-5-5`, `claude-sonnet-5`, `claude-sonnet-4-6`
- Haiku: `claude-haiku-5-5`, `claude-haiku-4-5-20251001`

Claude Sonnet 5.5, Claude Haiku 5.5 and Claude Opus 5 allow thinking off only at `high` effort or lower.